`AnalyticsConnectorActivity` is an object in the Claude platform's organization Analytics API that holds per-connector activity data for a given day. A companion type, `AnalyticsConnectorGroupBy`, names a dimension by which connector activity can be grouped:

```
AnalyticsConnectorGroupBy = "product" or "rbac_group_id" or "user_id"
```

Those three strings, `"product"`, `"rbac_group_id"` and `"user_id"`, are the only values that the type lists.